**Q: If an account belongs to a teammate and isn't in My Segments, Common Room's account-research skill won't find it, right?**

That's mistaken. The account-research skill in the Common Room plugin tells Claude to find the account's Organization record across the whole workspace, not just My Segments (the user's own segments). The search is by domain, using `companyWebsite`, or by name, using `companyName`. When the account turns out to be outside My Segments, Claude is instructed to say so.

Matching happens in a fixed order. An exact match comes first. If that returns nothing, Claude tries a partial match, and it must confirm that match with you before proceeding with the research.